After twenty interviews with customers of an invoicing tool, a UX researcher is asked to produce profiles of typical users. A colleague suggests brainstorming some characters on a whiteboard.

The synthesize-research skill in Anthropic's product-management plugin says these profiles, called personas, should emerge from research data, not imagination. It builds them in four steps:

1. Identify behavioral patterns: clusters of similar behaviors, goals and contexts across participants.
2. Define distinguishing variables, the dimensions that separate one cluster from another, such as company size, technical skill, usage frequency or primary use case.
3. Create a persona profile for each behavioral cluster, with a name and brief description, behaviors and goals, pain points and needs, context and representative quotes.
4. Validate with data by checking whether each persona segment can be sized using quantitative data.

The researcher therefore starts from the interview notes instead of the whiteboard.